Mailopoly is a plugin listed in the Claude marketplace on claude.com. According to its listing, the plugin connects all of a user's email accounts at once: Gmail, Outlook, Yahoo, iCloud and any IMAP mailbox. The listing says that the user's AI assistant then gets access to every one of those accounts through a single connection.